**What "Not copied to your storage" stops, and what it leaves running**

Choosing **Not copied to your storage** under **Safety Case and Transcript storage**, on a workspace's Data retention page in the Claude Console, ends only the copying of Transcripts and Safety Cases to your customer-owned Amazon S3 bucket. This applies to Enterprise Frontier Safeguards (EFS), in beta. If Sealed Safety Data still flows to that bucket, go no further with the retirement steps: leave the storage destination listed and leave the bucket's IAM roles in place.